**Why a card number can turn up in an inbox tile**

Felix, a touring sound engineer, has a tile on his iPhone that lists recent messages from a connected email app. He noticed that a line from one email displayed a full card number, and he had assumed Claude always filtered those out.

The tile is a Home Screen widget made with Claude for iOS, a beta feature on the Pro, Max, and Ultra plans. Claude is told not to show passwords or bank, card, or government ID numbers in a widget. That instruction isn't a guarantee about everything on screen: text from a connected app can still show one.

For Felix, this means the email text his widget displays may include such a number whenever the original message contains it.